Before agreeing to a large purchase, Simone, the owner of a coffee equipment store, wants to know how much came in today, what customers still owe her and what bills are waiting. Her books are in Bling.

She can ask Claude through Bling MCP, a Claude marketplace plugin that connects a Bling account to Claude. Its Financial Health capability gives visibility into daily revenue summaries, accounts receivable and payable, and cash flow. Accounts receivable are amounts owed to the business, and accounts payable are amounts the business owes. Simone phrases her questions in natural language, for example by asking for the daily revenue summary.

The plugin's finance-related tools include:

```
createAccountPayable
createAccountReceivable
listAccountPayables
getAccountReceivableBoletos
getBordero
```